Hana manages an engineering group and keeps hearing two complaints. Her administrator spends hours on routine platform chores, and her security engineer says coding agents write software without any awareness of security findings. She asks whether one tool is aimed at both problems.

According to its listing, the JFrog plugin for Claude Code has exactly these two purposes. It is meant to "simplify platform administration" of the JFrog Platform and to "bring DevSecOps context directly into agents' development process." DevSecOps refers to building security into development and operations work.

For the administrator, the plugin covers project tasks such as repository creation and permission management. For the security engineer, it brings vulnerability scanning, provenance verification and curation checks on artifacts to the agent. Hana's team would install the plugin with `claude plugin install jfrog@claude-plugins-official`, authenticate, and then make requests to Claude Code in natural language.